**Q: Who started Hume AI, and what was the company set up to do?**

Alan Cowen founded Hume AI in 2021. As Anthropic's case study on the company tells it, he had recognized a need for more comprehensive data and research, and he started Hume to advance the field of emotionally intelligent AI. The founding purpose was to build AI systems optimized for human wellbeing. Cowen described the aim this way: "We want the AI to understand what frustrates and confuses you, because it understands your voice and not just what you're saying. It can then learn from that and better understand your personal preferences."